At least one year separates release from retirement for Claude Sonnet 5.5. The release took place on September 28, 2026, and the model will not be retired before September 28, 2027. Developers can still send requests to `claude-sonnet-5-5` even though it is no longer the current Sonnet model. That combination of usable but superseded is expressed in its status, Active (legacy).